**Export in the Claude Desktop on 3P configuration window**

**Export** produces a file from the settings in the in-app configuration window of Claude Desktop on 3P, found at **Developer > Configure Third-Party Inference…**. After one device is configured for Claude Models on Google Cloud (Anthropic managed), the Claude API operated by Anthropic and billed through Google Cloud, reopen that window, click **Export** and deploy the resulting file to other devices with MDM (mobile device management). Each device needs Claude Desktop 19.9903.0 or later, or 19.28495.1 or later for in-app Google sign-in.